Mei maintains several agents for a translation agency, and each one begins its sessions with a glossary attached. She is compiling an inventory of where every glossary comes from: an upload, a web address, or content embedded directly.

She reads each deployment (a configured instance of an agent) with the `anthropic_beta_deployment` data source of the Anthropic Terraform provider, which is in public beta. The origin of an attached document is in `initial_events.user_message.content.document.source`, where `initial_events` are the events sent to each session immediately after creation. It has four source attributes: `base64`, `file`, `text` and `url`. The `file` source holds `file_id`, the ID of a previously uploaded file. The `text` source holds the plain text content in `data`. The `url` source holds the URL of the document to fetch in `url`. The `base64` source carries encoded document data. Her inventory gets four categories.